**Q: Searching for "anthropic" turns up a Ruby gem and a Rust crate with the same name. Are both official, and are both past beta?**

Both are official Anthropic client SDKs, but the Rust one is in beta. The Ruby SDK is the `anthropic` gem on RubyGems, with a latest version of `2.25.0`; it supplies Sorbet types and streaming helpers. The Rust SDK is the `anthropic` crate on crates.io, with a latest version of `0.5.0`; it gives you an async client with typed requests and typed errors. The identical package name is expected, since each is published in its own language's registry. Among Anthropic's eight client SDKs, Rust is the one marked as beta.